Organization-level enforcement is how HIPAA readiness works on the Claude API: the configuration for handling protected health information (PHI) applies to the organization. It is also permanent, since an administrator can't disable it after it has been enabled. A company that needs HIPAA-ready access and general-purpose access to the API should use a separate organization for each.